**Q: How does Claude for Manufacturing save the plant profile and rates, and can I skip the artifact pages altogether?**

A save happens on your yes in the `onboarding` skill, or when a value is written back later. The skill writes the files at `profile_path` and `rates_path`, then follows the `after_any_change` steps from the `install` command of `plant_setup.py`. For a first save, it runs `render` on each file, with `--kind rates` for the rates file. It reads the page before publishing if one already exists, publishes, reads the file back, and gives the line from `saved` word for word.

Answering `"yes, folder only"` skips the pages. In Cowork the files then last only for that task, and the skill must tell you so.